A print shop's preflight assistant uses Claude to review customer artwork notes before a job goes to press. The developer's overnight benchmark runs every test job at the lowest work setting, then every job at the next one up, and so on until morning.

That order muddies the comparison. The setting is effort on the Claude API, and elapsed seconds depend on more than the level: traffic load, time of day and the network all play a part. When one level runs entirely at midnight and another entirely at dawn, the gap between them may reflect the hour.

For timing on an eval, the developer should interleave the levels, alternating among them over the run instead of finishing one before starting the next. Each level is then sampled across the same stretch of time.